An RBAC (role-based access control) Group in an Anthropic organization is either provisioned by the identity provider or created directly, such as in the organization's admin settings. The Anthropic Terraform provider reports the first origin as `"scim"` and the second as `"direct"`. That value is read from `source_type`, a String attribute of the `anthropic_rbac_group` resource that is read-only and cannot be set in configuration.